**Pretty sure `AWS_REGION` overrides whatever is in the code. So if ops exports it, my `aws_region=` argument gets ignored?**

The precedence runs the other way. When `AnthropicBedrock` or `AsyncAnthropicBedrock` in the `anthropic` Python SDK 1.x picks a region, it follows this order:

1. the `aws_region=` constructor argument
2. `AWS_REGION` / `AWS_DEFAULT_REGION`
3. the region configured for the boto3 session / `aws_profile`

```python
client = AnthropicBedrock(aws_region="eu-west-1")
```

This client uses `eu-west-1` no matter what ops exports. If you want the environment to control the region, leave `aws_region=` out of the constructor. Just make sure that one of the lower sources supplies a value, because with no region from any of the three, construction raises `ValueError`.